**Q: Surely a thread goes idle while it waits hours for an MCP Task, so no runtime adds up? And do I need a new event handler?**

The thread doesn't go idle. In Claude Managed Agents (beta, header `managed-agents-2026-04-01`), an MCP Task is a long-running call on an MCP server, available in sessions with async tools. For as long as it runs, the thread's status is `running`, and runtime accrues.

You don't need a new handler, because an MCP Task produces the same events as any other MCP tool call. The `agent.mcp_tool_result` event arrives when the call ends. Until then, the agent has no view of the task's progress, even when the MCP server reports it.